**Has anyone tested Claude Code's auto mode against prompt injection?**

Yes, according to Anthropic. It reports that, in independent evaluation, Anthropic and external red teams (outside groups that attempt attacks as a test) were not able to demonstrate a successful prompt injection attack against Claude Code in auto mode. Auto mode is the setting in which safeguards check higher-risk actions before they run and block the ones they flag as risky. The result is Anthropic's own report of what testers could not demonstrate, and Anthropic pairs it with a warning: auto mode relies on classification systems and does not eliminate risk.